**The life cycle of data in Claude's legacy memory**

In the legacy memory experience, still in use at a small number of Claude Team and Enterprise organizations, memory is bound to the conversations it came from, and it is retained under existing chat data retention policies. Two kinds of data are involved: chat summaries, and the memory synthesis, which gathers key insights across a user's chat history.

A chat summary is stored alongside conversation data and follows the organization's retention policies. Deleting the conversation deletes its summary. The synthesis is stored with encryption at rest and is tied to the underlying conversations, so it updates as they are deleted or, on Enterprise plans, as they expire under a custom data retention period. Creating, modifying or deleting a conversation is reflected in memory within 24 hours. Enterprise data retention policies also apply to chat search and incognito chats.

Users have a direct route to deletion through past chat search, the paid-plan feature that lets Claude look up earlier conversations. When Claude references previous chats this way, it cites them with links back to the originals and offers the option to delete specific conversations.

Exports follow the same structure. All memory data is included in data exports: standard conversation history exports contain both the synthesis and the chat summaries, and each exported summary stays tied to its source conversation. Admins can export all memory in accordance with the organization's data retention policies.

Memory transfer is a separate feature. It exports a user's Claude memory for backup or migration and imports memories from other AI assistants, and it remains experimental and in active development.